A first `bash` call that keeps waiting, in a blank agent's session on a self-hosted Claude Managed Agents server, can mean that no worker is polling the session's environment. Built-in tools run on workers, so the call stays pending until one of them runs it. An administrator, the role that creates environments, can check by opening the environment in the server's browser console and viewing its **Workers** tab.